**The Enterprise Admin Console and object entries on earlier versions**

The Enterprise Admin Console withholds object entries of `allowedEgressHosts`, the egress allowlist of Claude Desktop on third-party (3P), from app versions before 20.3155.0. An object entry is one written with `host` plus `tools` or `surfaces` instead of as a plain host string, for example:

```json
{ "host": "*", "tools": ["WebFetch"] }
```

If the console's list consists only of objects, an earlier version receives no list at all. In that state nothing limits which sites Claude opens in that version's built-in browser. Wait until devices run 20.3155.0 or later before adding objects.